Data accuracy rising from 75% to over 90%, and underwriting review timelines compressed by more than 5x in early rollouts, are the results Anthropic reports for one firm's use of Claude in underwriting. The company is AIG, and the figures appear in Anthropic's guide to Claude for the financial industry.